**Porting my Claude Academy sync from Python to C#, maybe Java later. Do field names carry over?**

*I rely on `id`, `updated_at` and `badge_issued_at` from each enrollment.*

The spelling changes with the SDK. For an Admin API enrollment (one member's record in one Claude Academy course, available to Claude Enterprise organizations), the names are:

- **C# and Go:** `ID`, `UpdatedAt` and `BadgeIssuedAt`
- **Java:** `id()`, `updatedAt()` and `badgeIssuedAt()`
- **PHP:** `updatedAt` and `badgeIssuedAt` for the two timestamps

Their meanings hold across languages. The ID stays the same when an enrollment changes, the largest update time you've read is what you filter by on the next run, and the badge field shows whether and when the member got the course's badge. Use the latest version of whichever SDK you pick.